# Configuration review: forcing Claude Desktop to restart onto an installed version

An administrator of a third-party (3P) Claude Desktop deployment installs new versions with their own tools and wants open apps to restart onto them. The proposed values, listed by where they are set:

```text
MDM profile that sets only app-behavior keys:
  disableAutoUpdates                  true
  installedUpdateEnforcementHours     24

Bootstrap server response:
  installedUpdateEnforcementEnabled   true
```

**Blocking: no restart will happen.** The automatic restart is off by default and, with `disableAutoUpdates` set, is turned on by `installedUpdateEnforcementEnabled`. Because this app-behavior-only MDM profile sets `installedUpdateEnforcementHours`, the device ignores `installedUpdateEnforcementEnabled` from every other source, including a bootstrap server or a configuration file. Both restart keys belong beside `disableAutoUpdates`:

```text
MDM profile that sets only app-behavior keys:
  disableAutoUpdates                  true
  installedUpdateEnforcementEnabled   true
  installedUpdateEnforcementHours     24
```

**Question: is an interruption acceptable?** The value 24 is within the range of 1 to 72, but any number there makes the app restart when the hours end, even while someone is using the computer. Leaving the key unset gives 72 hours followed by a wait for 10 idle minutes.

**Note: 24 isn't a wall-clock deadline.** Hours accumulate only while the app is open and the computer is awake, and each start of the app resets them to zero. A task that Claude is working on also holds the restart, unless it is a task on an SSH host that the app expects to pick up again afterward.

**Blocking: order of rollout.** Confirm that devices already run a version that supports these keys. An older version can show a configuration warning at every launch, or reject this managed configuration and ignore the device's own configuration as well.